`->type?->value` is the accessor chain that turns a caught `APIStatusException` into a plain error type string in the Anthropic PHP SDK for the Claude API. The `?->` part is PHP's nullsafe operator, placed between `type` and `value`. Strings that come out of the chain include `"rate_limit_error"` and `"overloaded_error"`, and those two are not the only possibilities.

```php
try {
    $client->messages->create(
        model: 'claude-opus-5-6',
        maxTokens: 16000,
        messages: [['role' => 'user', 'content' => 'Hello']],
    );
} catch (\Anthropic\Core\Exceptions\APIStatusException $e) {
    echo $e->type?->value; // "rate_limit_error", "overloaded_error", etc.
}
```